Daniel, an operations analyst at a publisher, keeps a spreadsheet that maps each Workspace to its owning department and project. The sheet drifts out of date, and he would rather store those labels on the Workspaces themselves.

The `tags` parameter of the Claude API's Update Workspace endpoint (beta organization API) holds user-defined tags as key-value pairs. The values are strings, so a number such as a department code goes in quotes. The field also accepts null. One naming rule applies: a tag key may not begin with `anthropic`. Daniel's spreadsheet column called `anthropic_owner` needs a different key, such as `owner`.

He sends this body to `POST /v1/organizations/workspaces/{workspace_id}`:

```json
{
  "tags": {
    "owner": "editorial",
    "project": "catalog-summaries",
    "dept_code": "4410"
  }
}
```